**Q: Will turning on Claude's pull request reviews eat into our Team plan's usage? And how long does one take?**

It won't draw on your plan's included usage. Code Review for Claude Code, available on Team and Enterprise plans except for organizations with zero data retention enabled, is billed separately through usage credits. What a review costs depends on the pull request: cost scales with the PR's size and complexity, so bigger or more complicated changes cost more to review. As for timing, reviews finish in 20 minutes on average.